**Q: I'm adding error handling around the call that reads a Claude Tag Bundle's network rule. Which part of the response tells me exactly what failed, and are the endpoint's own codes the full list of things to handle?**

For Get Bundle Domain, the Claude API's beta endpoint at `GET /v1/organizations/claude_tag/bundles/{bundle_id}/domains/{domain_id}`, the specific code is the value of `error.details.error_code` in the response body. Branch on that value, for instance when it equals `api_key_scope_missing`, one of the endpoint's four codes that come with HTTP status 403.

Those four codes are not everything that can go wrong. Like any method, Get Bundle Domain can also return the Claude API's general HTTP errors, so your handler needs a path for those as well.